Which Workspaces are tied to these particular user profiles? Kenji, a developer at a tutoring software company, has that question about a few profiles in his Anthropic organization and wants Terraform to answer it.

The `anthropic_workspaces` data source in the Anthropic Terraform provider has a filter for this, `user_profile_ids`. It is a List of String holding profile IDs, which have the form `uprof_...`, and it returns only the Workspaces with one of those user profiles attached. It accepts at most 10 IDs. An empty list matches nothing, so passing `[]` gives Kenji no Workspaces rather than all of them. With this filter `before_id` isn't accepted, and paging goes forward with `after_id`.

```hcl
data "anthropic_workspaces" "by_profile" {
  user_profile_ids = ["uprof_..."]
}
```

Kenji replaces the placeholder with his real profile IDs.